**One Python call, two kinds of toolset**

Mixing built-in tools with tools from a Model Context Protocol (MCP) server takes one request in Claude Managed Agents (beta). The built-in set is listed as `agent_toolset_20260401`, the server's tools as an `mcp_toolset`, and the server itself is declared separately:

```python
servers = [
    {"type": "url", "name": "github", "url": "https://api.githubcopilot.com/mcp/"},
]
toolsets = [
    {"type": "agent_toolset_20260401"},
    {"type": "mcp_toolset", "mcp_server_name": "github"},
]

agent = client.beta.agents.create(
    name="GitHub Assistant",
    model="claude-opus-5-6",
    mcp_servers=servers,
    tools=toolsets,
)
```

Both lists go to the Python SDK method `client.beta.agents.create`, here for `claude-opus-5-6`. The URL form shown does not carry over to Amazon Bedrock, which uses AgentCore Gateways.